**My team builds branches on top of one another. Do I have to run Claude Code's review separately on each one?**

No, a single run can cover them. Since the week of December 14–18, 2026, Claude Code's `/code-review` command accepts `--stack`, which reviews a branch along with the branches it is stacked on:

```
/code-review --stack
```

The findings come back grouped by branch. If you add `--comment`, each finding is sent to the pull request of the branch it belongs to:

```
/code-review --stack --comment
```